`zoom-meeting-sdk-unreal`, the Unreal Engine skill in the partner-built Zoom plugin for Claude, is marked `user-invocable: false` and declares five trigger phrases. Both settings appear in the frontmatter, the metadata block at the top of its `SKILL.md` file:

```yaml
user-invocable: false
triggers:
  - "meeting sdk unreal"
  - "zoom unreal sdk"
  - "unreal zoom wrapper"
  - "blueprint zoom sdk"
  - "unreal meeting integration"
```

Four of the phrases contain the word "unreal", while "blueprint zoom sdk" names Blueprint instead.